**Q: Two quick ones on customizing Claude Code: can I configure the key for multi-line input, and can my statusline script see folders I added mid-session?**

Both arrived in Claude Code 2.1.47. For input, the release added a keybinding action called `chat:newline`, which makes multi-line input configurable (tracked as anthropics/claude-code#26075). For the statusline, it added `added_dirs` to the `workspace` section of the statusline JSON. That field exposes the directories you added with the `/add-dir` command to external scripts, so a statusline script can read them from the JSON (anthropics/claude-code#26096).